# Decision guide: changing Claude's instructions or tools partway through a session

**Which product are you calling?** In the Messages API, a new instruction is a `role: "system"` message appended to `messages`, known as a mid-conversation system message. In Managed Agents, send a `system.message` event, which covers that turn and every later one. An agent's own `system` field cannot change during a session.

**Is your model supported?** Mid-conversation system messages work on `claude-opus-5-6`, `claude-opus-5-5`, `claude-opus-5`, `claude-opus-4-8`, `claude-sonnet-5-6`, `claude-sonnet-5-5`, `claude-haiku-5-5`, `claude-fable-5-2`, `claude-fable-5-1`, `claude-fable-5`, `claude-mythos-5-2`, `claude-mythos-5-1` and `claude-mythos-5`. If yours is missing, either move to a listed model or put the instruction in the top-level `system` field.

**Do you need to change tools too?** Mid-conversation tool changes offer or withdraw tools between turns. They run on those same models but are in beta and need a beta header.

**Which platform hosts the model?**

| Platform | System messages | `inline-tools-2026-09-15` | `mid-conversation-tool-changes-2026-07-01` |
| --- | --- | --- | --- |
| Claude API | Stable | Yes | Yes |
| Claude Platform on AWS | Stable | Yes | Yes |
| Claude Models on Google Cloud (Anthropic managed) | Stable | Yes | Yes |
| Microsoft Foundry | Stable | Yes | Yes |
| Amazon Bedrock | Stable | No | Yes |
| Claude Models on Google Cloud (Google managed) | Stable | No | Yes |

For tool changes, send `inline-tools-2026-09-15` wherever both header columns say Yes, and `mid-conversation-tool-changes-2026-07-01` on the last two platforms. On Amazon Bedrock's bedrock-runtime, mid-conversation system messages are stable through InvokeModel only, and Converse does not support them.